**Taking a suspect Claude API key out of use**

Suppose one of your Claude API keys may have been compromised and you want to revoke it. The control sits beside the key itself. After logging into the Claude Console, visit platform.claude.com/settings/keys and find the affected key on the API keys page. Next to it are three horizontal dots, which open a menu when clicked. The revocation option in that menu does not use the word "revoke"; its label is "Delete API key."